Skiers using a resort app see a morning snow report that Claude writes from sensor readings. They can read it, but nothing they do instructs the model. The app's maker wonders whether Anthropic's agreement on offering no data retention concerns it at all.

The skiers are end users, meaning people outside the company who use its product or service. When end users can't direct or prompt the model, the company classifies each offering in its product. The snow report and any other Claude-powered offering in the app are classified one by one.

The company's own conclusion doesn't settle the matter. It can go without the **Platform Zero Data Retention terms** for those offerings only if its Anthropic account team confirms that it has only non-promptable offerings. The account team also advises on how the zero data retention eligibility check applies.